**Q: There seem to be two MCP client betas with different dates. Do I send both, or pick one?**

Pick one. `mcp-client-2025-11-20` enables the MCP connector, which lets Claude call tools on a remote MCP server from the Messages API. `mcp-client-2026-09-15` is sent in its place in multi-turn code, because it pins the tool list. Pinning matters on Claude Opus 5.6, Claude Sonnet 5.6, Claude Fable 5.2 and Claude Mythos 5.2, where a change to the server's tools can make the next request return a 400.

In Python:

```python
betas=["mcp-client-2026-09-15"],
```

Include the newer flag on every request of the conversation, and return assistant messages unchanged, `mcp_tool_listing` blocks included. It is offered on the Claude API and Claude Models on Google Cloud (Anthropic managed), so confirm that you run on one of them.